# Design Note: OAuth for a Recipe Service's Claude Connector

**Context.** Our remote MCP (Model Context Protocol) server has two groups of tools. Recipe search needs no account, while saved collections need the user's account. Customers will add the server to Claude by URL, which makes it a custom connector.

**When users sign in.** We will adopt lazy authentication for Claude connectors. With it, a person can search recipes immediately after adding the server. Claude asks for sign-in only on reaching a tool that depends on the person's account, such as one that opens a saved collection.

**How Claude identifies itself.** For a custom connector, our authorization server can see Claude arrive in any of three forms:

1. With the Client ID Metadata Document (CIMD) that Anthropic hosts for it.
2. Through Dynamic Client Registration (DCR, RFC 7591).
3. With an OAuth client ID that the customer registered with us and entered in the dialog.

We plan to handle all three forms.

**Client secrets.** We will require a secret only from confidential clients. Claude's custom connector dialog treats the client secret as optional, so customers have to supply one only where our authorization server insists on confidential-client authentication. DCR registers Claude as a public client, and CIMD normally does too.

**Refresh tokens.** Because those connections are public-client connections, we will rotate refresh tokens and return the new token in the same response that invalidates the old one. A refresh token that is no longer valid gets the error code `invalid_grant`.